**An empty event list right after a thread is created**

Seeing no events for a brand-new workflow run thread in Claude Managed Agents (beta) does not mean something broke. The server writes the thread's first event after `session.thread_created`, so a list request sent at once can come back with nothing. Streaming alone is not a fix, because a session thread's stream never resends earlier events. Connect to the stream before listing, then list, then compare `id` values and skip the streamed events that the list already covered.